Each team at Oluwaseun's fintech startup has written its own reviewer and tester agents for Claude Code, and the results vary from desk to desk. As head of developer tooling, he wants to switch off the ones stored in home folders and repositories.

The `"agents"` entry of `strictPluginOnlyCustomization` does this, and it belongs in managed settings only:

```json
{
  "strictPluginOnlyCustomization": ["agents"]
}
```

Claude Code then stops loading agents from `~/.claude/agents/`, from `.claude/agents/`, and from directories added with `--add-dir`. Built-in agents continue to load, and so do agents in the managed policy directory. Agents from plugins also keep loading, unless the plugin is a skills-directory plugin, meaning a plugin folder kept under `~/.claude/skills/` or `.claude/skills/`. His standard reviewer can live in the managed policy directory.